**Which Claude Code policy location ranks highest?**

*I've found several places where organization policy for Claude Code can live. What's the pecking order, and do they all work on every OS?*

Claude Code looks at four sources of managed settings, its organization policy, in this priority order:

1. **Highest:** server-managed settings, delivered from the claude.ai admin console or a self-hosted Claude apps gateway. All platforms.
2. **High:** OS-level policy, meaning a plist on macOS or the HKLM registry on Windows. Only those two platforms.
3. **Medium:** the file `managed-settings.json` on disk. All platforms.
4. **Lowest:** the Windows user registry under HKCU. Windows only.

Server-managed and file-based delivery are therefore the two that cover every platform, including Linux.